Seametric Mobile Analytics is a Claude marketplace plugin for mobile apps and games, and its coverage includes ad spend on four platforms: Google Ads, Meta, TikTok and Snapchat. A user can ask Claude about spending on any of them. Access is read-only, and the listing states that Seametric never changes campaigns or budgets.